# Anatomy of a web search response in the Claude Messages API

When Claude uses the web search tool directly, meaning that it calls the tool itself and not from code, the assistant message in a Messages API response usually unfolds in four stages. A `text` block states Claude's decision to search. A `server_tool_use` block records the call and its query. A `web_search_tool_result` block holds what came back. Finally, `text` blocks give the answer, with `citations` attached to the sourced passages.

The middle two stages look like this:

```json
[
  {
    "type": "server_tool_use",
    "id": "srvtoolu_01WYG3ziw53XMcoyKL4XcZmE",
    "name": "web_search",
    "input": {"query": "claude shannon birth date"}
  },
  {
    "type": "web_search_tool_result",
    "tool_use_id": "srvtoolu_01WYG3ziw53XMcoyKL4XcZmE",
    "content": [
      {
        "type": "web_search_result",
        "url": "https://en.wikipedia.org/wiki/Claude_Shannon",
        "title": "Claude Shannon - Wikipedia",
        "encrypted_content": "EqgfCioIARgBIiQ3YTAwMjY1Mi1mZjM5LTQ1NGUtODgxNC1kNjNjNTk1ZWI3Y...",
        "page_age": "April 30, 2025"
      }
    ]
  }
]
```

The result's `tool_use_id` repeats the call's `id`, which ties the two blocks together. A successful search fills `content` with a list of `web_search_result` objects. In each one, `url` and `title` identify the page, `page_age` says when the site was last updated, and `encrypted_content` is encrypted material to pass back in multi-turn conversations.

Citations need no switch, because web search always has them on. Every citation is of type `web_search_result_location` and has four further fields: `url`, `title`, `encrypted_index` and `cited_text`, an excerpt of at most 150 characters. The search count appears outside the content, at `usage.server_tool_use.web_search_requests`.

Dynamic filtering, in which Claude runs code that filters results before they reach the context window, extends this layout. It comes with `web_search_20260209` and later versions, on Claude 4.6 and later models and Claude Mythos Preview. Such responses add the code execution tool's result blocks, and each nested call-and-result pair has a `caller` field that points to the code execution call behind it.